**Q: I've got 15 links I'd like Claude to read through the Lyrenth plugin, and a couple of them might be dead. My understanding is that I can send them all together and a bad link won't sink the whole batch. Have I got that right?**

Yes, on both counts. Lyrenth's `read_urls` tool batches up to 20 URLs in a single call, so 15 links fit in one request. It also has per-URL error isolation, which means that one failure does not block the rest: if a link fails, the other pages are still read. The plugin's other reading tool, `read_url`, reads just one page. A list of more than 20 URLs exceeds what one `read_urls` call accepts and would need more than one call.